**I'm maintaining an Android app that embeds Zoom meetings, and SDK upgrades make me nervous. Does the Zoom plugin for Claude suggest any habits for staying compatible?**

It does. The Android versioning and compatibility reference in the Zoom plugin's Meeting SDK skill, found in anthropics/knowledge-work-plugins, lists three practices for the Zoom Meeting SDK for Android. First, pin the exact SDK artifact version in Gradle, the build tool where your app declares the dependency. Second, track the enum and interface additions that appear between releases. Third, validate your custom UI flows after each SDK update, because the reference rates them as more likely to break than the default UI.